During a no-blocking trial of a screening server at a nonprofit, two things surprise the developer: a tool call the server denied ran anyway, and one volunteer coordinator's upload to Claude was refused.

Both match how shadow mode works in Inference hooks, the Claude Enterprise feature that asks an organization's AI security server for allow or deny verdicts. In shadow mode a deny blocks nothing. With **Validate tool calls** on, which requires **Check prompts and tool calls**, the server also receives tool call frames describing the tool calls in Claude's responses, and none of those calls is blocked. Files are the exception: with **Check files** (beta) on, a few files are still refused in shadow mode, for example when Anthropic can't read the organization's settings. The refused upload therefore doesn't mean the server's deny was enforced.